A freelance data engineer, Noor, runs a stopwatch app to learn how much of her Claude Code work is her own typing and how much is the tool working. She keeps forgetting to stop it.

Claude Code measures this itself with the OpenTelemetry active time metric, `claude_code.active_time.total`. It tracks time while a user types a prompt in the terminal, and time spent on CLI processing in the main conversation. The `type` attribute separates the two: `"user"` marks keyboard interactions, and `"cli"` marks tool execution and AI responses.

Noor enables telemetry and picks a metrics exporter before launching:

```bash
export CLAUDE_CODE_ENABLE_TELEMETRY=1
export OTEL_METRICS_EXPORTER=console
claude
```

The metric's unit is `s`. Grouping by `type` gives her the split she wanted, with the `"cli"` share covering processing in the main conversation.